When a default model is pinned on Bedrock, Vertex or Foundry, Claude Code's detection of its effort and thinking capabilities can be overridden, and its label in the `/model` picker can be customized. Both options came in Claude Code 2.1.84 as environment variables for these third-party providers. The picker label is set through the `_MODEL_NAME` and `_DESCRIPTION` variants, while the capability override uses `ANTHROPIC_DEFAULT_{OPUS,SONNET,HAIKU}_MODEL_SUPPORTS`.